**Counting sessions that touched the ticket tracker**

A software vendor's IT team is building a renewal worksheet that asks how many Cowork sessions used the Atlassian connector. The answer seems far too small given how often staff mention it. Most of their sessions are cloud sessions, which run in Anthropic-managed environments instead of on the user's machine.

The worksheet reads `distinct_session_connector_used_count` from connector usage in the Claude Enterprise Analytics API, where this connector appears under the normalized name `atlassian`. That field can leave out many Cowork cloud sessions. The limitation applies in both `cowork_metrics` and `chat_cowork_unified_metrics.sessions`, the object for Chat and Cowork unified, which brings Cowork's features into claude.ai chat.

The undercount can occur on any date, so choosing a later date range does not remove it. The worksheet should state that many cloud sessions may be missing from the figure.